**First time writing a classifier prompt. What did the lowest-cost answer format in Anthropic's Claude Sonnet 5 triage test spell out?**

It constrained the line count, each field, and where to stop:

```
4. Finish with exactly one line in this form: DECISION | LABEL | REASON where DECISION is one of: triage-now, needs-info, close-duplicate; LABEL is one of: bug-confirmed, needs-more-info, duplicate-candidate, feature-request, upstream-issue, perf, ui-polish; REASON is one clause under 15 words. Output nothing after that line.
```

Two of the three fields are picked from closed lists, the only free text has a word limit, and the last sentence rules out trailing commentary. On the 20-issue job in August 2026, with prompt caching on, this instruction cost less than both the two-line and memo alternatives.